Rejecting a poor curation result leaves the original memory of a Claude Managed Agents agent unchanged. The job leaves its input memory store and input sessions unmodified and deletes none of them; its work lands in a different store. After the job completes, that store behaves like any other memory store in the workspace, so a developer can look through it in the Claude Console or with the Memory Stores API, then archive or delete it if it is unwanted. This job is called a dream, and it is a research preview on the Claude API.